Auditing the product listings of a huge hardware-store catalogue keeps an agent busy for a very long session. The current design front-loads findings from every department, so plumbing notes crowd the prompt while the agent examines paint.

Just-in-time context retrieval suits this job better, and it is the context engineering pattern that Claude's memory tool supports. The agent writes its findings to memory files as it goes and reads a file back only when the task calls for it. On reaching the paint department, it can fetch what bears on paint and leave the rest in storage.

The pattern wins over loading everything up front when a long-running session would otherwise overwhelm the context window and the active context ought to stay on the current task. The memory tool runs on Claude 4 and later models, with the developer's application executing each read and write under `/memories`.